**Our hand-kept spreadsheet of tool support keeps going stale**

*We track by hand which Claude models take web search and which take code execution. Someone forgets to update it every launch. Is there an endpoint for this?*

The Models API can supply that data. On October 6, 2026, it gained `capabilities.server_tools`, which reported for each model whether it accepts the web search tool and the code execution tool. Both endpoints started returning it:

```
GET /v1/models
GET /v1/models/{model_id}
```

For the code execution column, read `capabilities.server_tools.code_execution`. Avoid filling that column from the top-level `capabilities.code_execution`, because that field covers whether code can call the other tools in a request.